**`cacheCreationEphemeral5mInputTokens` and `cacheCreationEphemeral1hInputTokens`**

These two optional fields on `ModelUsage`, the per-model usage type in result messages of the Claude Agent SDK for TypeScript, count cache-write tokens by lifetime: the first covers the 5-minute lifetime and the second the 1-hour lifetime. Both require Agent SDK v0.3.311 or later. Neither field, nor their sum, is the cache-write total. That total is `cacheCreationInputTokens`, which already contains both counts and may be larger than the two added together.

```typescript
// Fields of ModelUsage
cacheCreationInputTokens: number;
cacheCreationEphemeral5mInputTokens?: number;
cacheCreationEphemeral1hInputTokens?: number;
```